**Q: We're on Claude for Government, and our OpenTelemetry collector for the Office add-ins comes from the admin settings. Does it get everything, the way a normal custom collector does?**

No. When the collector is delivered by an administrator-managed settings document, such as the one Claude for Government delivers, the Claude for M365 add-in follows that document. It includes only the content categories the administrator selected. It sends log records for prompts, model calls, and tool calls to `{your_url}/v1/logs`, and it sends spans only while the administrator has turned traces on. Tool inputs arrive only if the tool inputs category is selected. Tool outputs need two settings: the tool outputs category must be selected and traces must be on.